The 3-statement-model skill in Anthropic's anthropics/financial-services repository sets out how Claude should analyze a template before populating it. Claude uses Excel's Trace Precedents/Dependents (Formulas → Trace Precedents) to understand cell relationships and opens Formulas → Name Manager to find named ranges that may control key inputs. It then identifies which tabs feed into others, for example Assumptions → IS → BS → CF (Income Statement, Balance Sheet, Cash Flow Statement), notes supporting schedules and their linkages to the main statements, and documents the template's line items and structure.